A publishing house runs the tunnel stack for its manuscript-search server on one machine, and later extended it with an added host. While auditing the MCP tunnel in Claude Enterprise, the engineer has two machines but can find only one certificate authority (CA) between them, and she wonders whether she has lost one.

One CA is the expected result for this pair. On a Claude Enterprise MCP tunnel, an added host uses its first host's CA, so it contributes no separate fingerprint to the list of CAs in use that she gives the Owner for comparison with **Certificates**.

The added host still matters later in the check. If a CA replacement failed or isn't finished, or a CA was lost, a proxy on the added host might still serve the old server certificate. In that case she adds the old fingerprint from her records.